`permissions.deny` in Claude Code's managed settings reaches beyond the terminal. A rule there that denies `Bash` with no pattern also stops Claude from running shell commands in Cowork (local mode) in Claude Desktop, because Cowork runs Claude Code on the member's computer. The rule counts when it sits in a local `managed-settings.json` file or a device management policy, and it stops applying to Cowork if the Claude Desktop policy sets `requireCoworkFullVmSandbox` to `true`.